**Q: Writing a validator for retention changes in the Claude Compliance API feed. What are the allowed values?**

Retention changes arrive as a `data_retention_periods` entry in the `updates` array of a `claude_organization_settings_updated` activity from `GET /v1/compliance/activities`. The objects in its `current_value` array accept these values:

- `data_type`: `"all"`, `"artifact_private"`, `"artifact_shared"`, `"chat"` or `"project"`
- `timescale`: `"day"`, `"month"` or `"indefinite"`
- `duration`: a number with a minimum of -2147483648 and a maximum of 2147483647

Note that private and shared artifacts are distinct data types, and that there is no week or year timescale. The stated range for `duration` includes negative numbers, so a validator that accepts only positive values is stricter than the API's schema. The whole `current_value` may also be null or absent.